New requests keep flowing over another open connection when Anthropic closes one of an MCP tunnel client's connections in Claude Enterprise, which can happen at any time, including during Anthropic's deployments. No action is needed for the client to reconnect. Act only on a climbing `attempt` value, a pod that is no longer Ready, or more than 1 minute with every connection down. The log line for these events is `relay disconnected, reconnecting`, where `relay` means Anthropic's tunnel endpoints.